**Defining a type for the event that announces a new workflow run. Which fields does it have, and is anything nullable?**

That event is `workflow_run.created`, the first event of a workflow run in Claude Managed Agents (beta). A run is one execution of an agent-written program, and phases are the stages that the program declares.

```json
{
  "type": "workflow_run.created",
  "id": "sevt_01abc...",
  "workflow_run_id": "wrun_01J8XkN5uT3vHpLqRfWdY2",
  "name": "Find change-of-control clauses",
  "description": "Reads each contract and lists those that have the clause.",
  "phases": [
    { "id": "wrph_01Kd3b7c9", "name": "Reconcile the findings", "description": null }
  ],
  "processed_at": "2026-10-09T14:01:45Z"
}
```

Make `description` nullable: it is `null` when the workflow gives none, as in the phase above. The `phases` list is always present and can be empty. Event IDs start with `sevt_`, run IDs with `wrun_`, and phase IDs with `wrph_`.